**400 error on `between_tools` after changing the model ID**

*Switched from Claude Sonnet 5.5 to 5.6 and every call fails. My request has `thinking: {"type": "between_tools"}`. What gives?*

That setting turns thinking off on Claude Sonnet 5.5, and Claude Sonnet 5.6 doesn't allow thinking to be turned off. The Claude API rejects the request with a 400 error whose message begins:

```text
"thinking.type.between_tools" is not supported for this model.
```

The migration path for thinking-off code is adaptive thinking, which Claude Sonnet 5.6 uses on every request, at `low` effort. Drop the `thinking` field or replace its value with `{"type": "adaptive"}`, and set effort to `low` explicitly, because the default on Claude Sonnet 5.6 is `medium`.